Drawing charts directly in the terminal was the subject of an Anthropic changelog entry published on November 20, 2026. The capability applies to the command-line interface (CLI) of Claude Code. The component behind it was new at the time of the announcement: a mod that comes built into Claude Code and goes by the name easel.